**I use Claude in the browser and sometimes the desktop app. One of my connectors keeps showing its own little app in the conversation, and I'd like to switch that off just for me. Where's the setting?**

It is in the connector's tool permissions, and the steps are the same in claude.ai on the web and in the Claude desktop app:

1. Go to your connectors at https://claude.ai/customize/connectors/yours and select the connector.
2. Under **Tool permissions**, find the **Interactive tools** group.
3. Select **Blocked** for the whole group, or for a single tool if you only want to stop one.

Once a tool is blocked, Claude can't use it at all, so requests that relied on it may go unanswered. The connector's remaining tools continue to work.